**Designing tools for programmatic tool calling (Claude API)**

Programmatic tool calling has Claude call tools from code in a code execution container (`code_execution_20260120` or later), so results are deserialized by a script. Three design practices follow. Describe the output format in detail, covering JSON structure and field types. Return structured data, since JSON and other machine-readable formats work best for programmatic processing. Keep responses concise by including only necessary data, which minimizes processing overhead. This Python line shows how such code can parse a result:

```python
file_info = json.loads(await get_file_info({"path": path}))
```